**A teammate with just the Developer role could read our organization's total cost in the Claude Console, though we never granted `ListAccountCost`. Is something misconfigured?**

That is how the Claude Console works on Claude Platform on AWS. A session covers the whole organization, not one workspace, and some Claude Console pages bypass IAM action checks. On those pages, a principal with either Claude Console role, Admin or Developer, can see the whole organization's usage, cost and rate limits, whatever its IAM policies allow.

`ListAccountCost` authorizes the API route `GET /v1/organizations/analytics/cost`, and withholding it doesn't hide cost on pages that skip the checks. The permission to review is `AssumeConsole`, the IAM action that lets a principal open the Claude Console. Grant it only to principals who may see and act on the whole organization.